Sorting the keys of each tool schema and fixing the order of the tool list are two habits that keep prompt caching working on the Claude API. A third is sending the same set of tools on every turn, with none added or dropped midway. Without them, the `tools` array can differ between turns, even through nothing more than `input_schema` JSON being serialized differently. Cache diagnostics flags any of these differences with the `cache_miss_reason` type `tools_changed`.